An accountant who writes some Python wants to ask Claude questions about two companies' filings, and she wants each company's pages kept in its own pile so the figures do not get mixed.

LlamaIndex's `SimpleDirectoryReader`, imported from `llama_index.core`, can load one file at a time through its `input_files` argument. The Claude Cookbook recipe for `SubQuestionQueryEngine`, published March 1, 2024, does this with the Uber and Lyft 2021 10-K SEC filings:

```python
from llama_index.core import SimpleDirectoryReader

lyft_docs = SimpleDirectoryReader(input_files=["lyft_2021.pdf"]).load_data()
uber_docs = SimpleDirectoryReader(input_files=["uber_2021.pdf"]).load_data()
```

Printing `len()` of each list showed 238 pages for Lyft and 307 pages for Uber. The recipe goes on to build a separate index from each list, with Claude Opus 5.5 as the LLM. The accountant can follow the pattern with her own PDF names.